An esports stats site lets Claude run code over match results. In one long job, Claude saves a rankings table early on, the work pauses, and after the follow-up request the table no longer exists.

The follow-up left out the container ID. When a Claude Messages API response with `stop_reason` `pause_turn` includes a `container`, that container holds the turn's files. A continuation without its ID starts a new container, and the files from earlier in the turn are lost. With the Python SDK, pass `response.container.id` as `container`:

```python
messages.append({"role": "assistant", "content": response.content})
container_id = response.container.id if response.container else None

response = client.messages.create(
    model="claude-opus-5-6",
    max_tokens=4096,
    messages=messages,
    tools=[{"type": "code_execution_20250825", "name": "code_execution"}],
    container=container_id,
)
```

The paused content goes back unchanged, along with the same code execution tool. When Resumable Messages (beta) is enabled, the continuation uses the resumption token.